Running a cache probe has two side effects to plan for. The probe is a scratch script that checks Claude API prompt caching by sending the same representative request twice, and both requests are real calls, so tokens are spent. It may also execute the project's tools, because it is built on the project's own stack. If any tool in the request mutates state, the probe should be pointed at a scratch environment. It should be run only after approval has been given.